An architecture firm went through Anthropic's review some time ago and was approved. Now it is adopting a document-search product built on Claude, and that product's vendor has sent a link for zero data retention or Enterprise Frontier Safeguards (EFS, in beta). The firm's IT developer starts gathering registration papers all over again. That work isn't needed, because a company that Anthropic has already approved skips the application. The developer opens the link, which leads to the Verification Portal, Anthropic's site for applying to programs, and signs in to the company's organization. Clicking **Link profile** links the organization to the developer's user profile at the vendor. From there the firm goes straight to the Finish setup step. The link lasts about an hour, so an expired one means asking the vendor for another.